**Q: A new Claude model is out, and I'm tempted to switch based on the announcement alone. Is there a saner process?**

There is, and it has four steps. First, create benchmark tests specific to your use case. Second, run the candidate models against the prompts and data that your application actually uses. Third, compare performance across the models, looking at accuracy of responses, response quality, and handling of edge cases. Fourth, weigh the performance differences against the cost differences.

Put the most care into the first step. Having a good evaluation set is the most important part of the process. The same four steps apply whether you are upgrading to a newer Claude model or changing to a different one, for example from Claude Haiku 5.5 to Claude Sonnet 5.6.